The troubleshooting table in the MultiVI reference of the bio-research plugin's scvi-tools skill covers two problems that involve the balance between the RNA and ATAC modalities. For different cell counts, it names cells missing in one modality as the cause and recommends using common cells only. For training instability, it names imbalanced modalities as the cause and recommends normalizing feature counts.